**Q: I logged in to Anthropic's Verification Portal expecting an "Accept terms" button for Enterprise Frontier Safeguards. I see "Apply" instead, and a friend at another company sees "View." What do these mean?**

The label on the **Enterprise Frontier Safeguards** card tells you the next step. Enterprise Frontier Safeguards (EFS) is in beta and available only to eligible organizations, so approval comes before access.

**Apply** means your company needs to apply for EFS. **View** means the company has already applied, so your friend's next move is to wait for the decision. If you can't sign in to the portal, or nothing explains your lack of access, ask your Anthropic account team or contact Anthropic support.